**No client event kills a run or its threads**

A developer who wants to halt the work of a Claude Managed Agents workflow run (beta) has no event that does it directly; even `user.interrupt` ends no run. Targeting the individual threads in which the run's agents work fails too, since they can't be stopped by ID or archived while the run is open. The agent can be asked to stop its runs. The client request that can itself end open runs is archiving the session.